`GET /v1/files`, filtered to a Claude Managed Agents (beta) session, reports an output file once that file's upload is complete. Presence in the response is therefore the signal that the file is ready to download. Absence of an expected file from `/mnt/session/outputs/` may only mean the upload is still finishing, so pause briefly and repeat the request. The session filter, `scope_id`, needs the `managed-agents-2026-04-01` beta header.